Every Monday, Aiko's sales team meets on Zoom, and she would like live numbers to appear beside people's faces. Her engineer, who has so far only placed participants and backgrounds, asks what else the job takes.

The Immersive Experiences guide in the Zoom plugin for Claude, part of Anthropic's `knowledge-work-plugins` repository, calls this the interactive dashboard pattern: participants plus live data panels. Its key APIs are `drawParticipant` and `drawWebView`, both from the Zoom Layers API, which lets an app take over a meeting's video display.

One other pattern in the guide uses `drawWebView`. The game show pattern, custom positions with animated overlays, lists three APIs: `drawParticipant`, `drawImage` and `drawWebView`. The two patterns differ in `drawImage`, which the game show includes and the dashboard does not. Aiko's engineer adds `drawWebView` to what he already knows.